**Category placeholders in Anthropic's Engineering plugin**

The Engineering plugin in Anthropic's GitHub repository anthropics/knowledge-work-plugins is a software engineering plugin designed primarily for Cowork, Anthropic's agentic desktop application, and it also works in Claude Code. It works standalone with the user's input, and it can draw on outside tools that the user connects through MCP servers.

Its files refer to those outside tools through placeholders of the form `~~category`. A placeholder stands for whatever tool the user has connected in that category. The placeholder `~~source control`, for example, might mean GitHub, GitLab, or any other version control system (VCS) that has an MCP server.

The plugin's CONNECTORS.md file describes this design as tool-agnostic. Workflows are written in terms of categories such as source control, CI/CD and monitoring rather than specific products. The plugin's `.mcp.json` file pre-configures particular MCP servers, but any MCP server in the same category works.

Seven categories are defined, and each has its own placeholder:

- Chat: `~~chat`
- Source control: `~~source control`
- Project tracker: `~~project tracker`
- Knowledge base: `~~knowledge base`
- Monitoring: `~~monitoring`
- Incident management: `~~incident management`
- CI/CD: `~~CI/CD`

Source control shows how the included server and the alternatives relate. The plugin includes a GitHub MCP server for this category, and it names GitLab and Bitbucket as other options. A workflow that mentions `~~source control` therefore applies to a team on GitHub through the included server, and it applies to a team on GitLab or Bitbucket once that team connects an MCP server for its own system.